`BOT_JOIN_RETRY_ATTEMPTS`, `BOT_JOIN_RETRY_INTERVAL_MS`, `BOT_RECONNECT_MAX_ATTEMPTS` and `BOT_RECONNECT_BASE_DELAY_MS` are the environment variables that configure retries in the Zoom plugin's Linux Meeting SDK bot guide. It shows three example profiles, with values in that order: high-priority production with aggressive retries (10, 30000, 5, 1000), conservative cost-sensitive batch processing (3, 120000, 2, 5000), and fail-fast development/testing (2, 10000, 1, 1000). The production profile reads:

```bash
export BOT_JOIN_RETRY_ATTEMPTS=10
export BOT_JOIN_RETRY_INTERVAL_MS=30000  # 30s
export BOT_RECONNECT_MAX_ATTEMPTS=5
export BOT_RECONNECT_BASE_DELAY_MS=1000  # 1s
```